**Q: I run the Claude Agent SDK for TypeScript with `persistSession: false`. After my script finishes, I go looking for the output file from a background task and it's gone. Did the task fail?**

The missing file does not by itself mean the task failed. Version 0.3.354 of the Claude Agent SDK for TypeScript changed what `persistSession: false` cleans up: when the Claude Code process exits normally, a background task's `output_file` is removed. Code that opens the file after the session has closed finds nothing there.

Move the read earlier. Open the `output_file` and take what you need from it while the session is still running, before it ends.